**Same list command, different output in a pipe**

`ant models list` behaves in two ways. Typed at a terminal, it opens the interactive explorer, a fold-and-search view of the Claude API response. Piped into another program, it writes indented JSON. Retrieve commands in the `ant` CLI switch in the same manner, whereas commands that create or modify a resource use the `auto` format. To choose the output explicitly, whatever the destination, set the `--format` flag:

```bash
ant models list --format json
```